An interactive Claude Code session started inside another one, such as in a terminal window Claude opened, normally doesn't show up in the session picker in your own terminals. Sessions in a tmux server that Claude started are the exception, since the picker lists them already. To see your next nested session in the picker, set `CLAUDE_CODE_FORCE_SESSION_PERSISTENCE=1` at the time you start it.